A graph theorist has run `/math-proof:siege`, the multi-agent skill of the math-proof Claude Code plugin, on a coloring conjecture. Several workers sketched promising arguments without finishing them, and she wonders whether those sketches get a last serious attempt.

They can, through the skill's SELECT BRIEF, which is the commit step. The judge, the sub-agent directing the attempt, reads the problem, its running notes, the draft `DIR/proof.md` (DIR is the run directory), the final round's results and the claims ledger. Any result with a concrete route toward the goal, such as a named lemma chain or a specific construction, gets a commit query at the full thinking budget, in this form:

```
Route: [the route]. Write the full rigorous proof.
```

A sketch naming its lemmas in order is the kind of result that qualifies.